None of the named arguments on `messages->create` match the field that a developer of a chess-training site wants to include in a Claude request, so he considers building the HTTP call by hand. The Anthropic PHP SDK already lets any endpoint carry undocumented or extra values through `Anthropic\RequestOptions`, with one option each for the query string, the body and the headers:

```php
use Anthropic\RequestOptions;

$message = $client->messages->create(
    maxTokens: 1024,
    messages: [['role' => 'user', 'content' => 'Hello, Claude']],
    model: 'claude-opus-5-6',
    requestOptions: RequestOptions::with(
        extraQueryParams: ['my_query_parameter' => 'value'],
        extraBodyParams: ['my_body_parameter' => 'value'],
        extraHeaders: ['my-header' => 'value'],
    ),
);
```

Spelling matters inside these arrays. Keys are written the way the Claude API spells them, such as `max_tokens`, and not in the form of the SDK's named argument `maxTokens`.